`user_profile_ids`, `UserProfileIds`, `UserProfileIDs` and `userProfileIDs` are all SDK spellings of one Claude Admin API filter, `user_profile_ids[]`. It narrows the External Storage list (`GET /v1/organizations/external_storage`), the registered buckets for Enterprise Frontier Safeguards (EFS), by up to 10 user profile IDs. Each client names it this way:

- Python, TypeScript, Ruby: `user_profile_ids`
- C#: `UserProfileIds`
- Go: `UserProfileIDs`
- Java: `.addUserProfileId()`
- PHP: `userProfileIDs`
- Rust: `.user_profile_ids()`
- CLI: `--user-profile-id`